**An explicit marker at the end of the shared portion**

An explicit `cache_control` marker sets a Claude API prompt cache breakpoint on a block the developer picks. It is the correct tool when a prompt finishes with content unique to that request, such as retrieved rows, per-request context or a one-off question. Automatic caching (top-level `cache_control`) would put its breakpoint after that unique tail, charging the cache write premium every time for bytes no later request reads. Mark the last shared block instead.

```json
"content": [
  {"type": "text", "text": "<shared examples>", "cache_control": {"type": "ephemeral"}},
  {"type": "text", "text": "<this request's question>"}
]
```